An events agency already streams live data from Zoom meetings to its own server. A client now wants the same thing for webinars, and later for a custom video app. The project lead needs to know whether each is a rebuild.

It is not, according to the RTMS connection architecture reference in the partner-built Zoom plugin in anthropics/knowledge-work-plugins. Zoom RTMS uses a two-phase WebSocket design, with a signaling connection for control and a media connection for data, and that design is identical across all RTMS products: meetings, webinars and Video SDK sessions. Two things differ: the name of the initial webhook event and the ID field in its payload. Meetings and webinars use `meeting_uuid` (webinars do not use `webinar_uuid`), and Video SDK uses `session_id`.

```javascript
const idValue = payload.meeting_uuid || payload.session_id;
```

Once connected, the signaling and media protocols are the same, so that code can be shared.